# Design note: keeping a daily, per-workspace cost table on the legacy cost report

**Context.** Our finance dashboard stores Claude API costs per day and per workspace. It is fed by Get Cost Report, `GET /v1/organizations/cost_report`, whose basic call looks like this:

```bash
curl -G https://api.anthropic.com/v1/organizations/cost_report \
    -H 'anthropic-version: 2026-10-21' \
    -H "Authorization: Bearer $ANTHROPIC_API_KEY" \
    -d 'starting_at=2024-10-30T23:58:27.427722Z'
```

**Scope.** This endpoint is part of the legacy Usage and Cost API. We maintain the existing loader on it, and any new integration goes to `GET /v1/organizations/analytics/cost` in the Usage and Cost Analytics API.

**Row key: the bucket's start.** Every time bucket in the response's `data` array has `starting_at`, `ending_at` and a `results` array of cost items. A daily bucket runs from midnight to midnight UTC, for example from `"2025-08-01T00:00:00Z"`, which is included, to `"2025-08-02T00:00:00Z"`, which is excluded. We label rows by `starting_at`, since labeling by `ending_at` would put each cost on the following date. Days with no costs still arrive, with an empty `results` list.

**Workspace column.** A cost item's `workspace_id` holds an ID such as `"wrkspc_01AbCdEfGhJkLmNpQrStUvWx"`. A `null` has two possible meanings: the request did not group by workspace, or the cost belongs to the default workspace. The loader always includes `workspace_id` in `group_by[]`, which removes the first meaning and lets us record `null` as the default workspace.

**Paging.** While a response says `"has_more": true`, the loader copies `next_page`, a cursor like `"page_MjAyNS0wNS0xNFQwMDowMDowMFo="`, into the `page` query parameter of the next request to the same endpoint. The cursor is opaque, so we never parse or build one. If the API answers HTTP 400 with `error.details.error_code` set to `report_page_too_large`, the loader lowers `limit` and pages through the rest.